Most cases in the eval for a 3D-printer settings advisor on the Claude API come out the same whichever prompt is tested. The developer's noise floor, the size of difference that chance alone can produce, is still larger than the gain she hopes to find.

She can trim the eval to its discriminating cases, the ones that tell the compared variants apart, and iterate on that smaller set. The trim carries a condition: at the end she runs a confirmation on the full case set.

Trimming is the last of four levers in order of cost. More reps come first as the cheapest, then more cases, then a pairwise or continuous metric in place of a binary one. She considers those three before trimming. If her tuning also uses a train/test split, that split is still drawn at random, never by baseline score.